Confirmed results and unconfirmed ones are kept apart in the report: anything unproven, unresolved or refuted goes in a separate list. The main body carries the pin that reachability claims are relative to, the scope, numeric measurements, each confirmed candidate with how it moves along a reachability axis (for example pre-authentication to post-authentication), and every gate patch marked unverified, since nothing of the target is built or run. Claude is asked for this report by stage 1, Default Attack Surface Reduction, of the attack-surface-analysis skill in Anthropic's Claude Security plugin.